A game studio's release pipeline is supposed to upload its first plugin into a freshly created, still empty plugin collection in Claude Enterprise. The engineer tried reading the collection's ID off existing plugins, but there are none yet.

The Plugins API, which is for Claude Enterprise organizations only, calls such a collection a marketplace. `GET /v1/organizations/plugin_marketplaces` (Enterprise Admin API key, `read:plugins` scope) is the way to find a marketplace's ID before it holds any plugin. With that `marketplace_` ID, the pipeline can upload into the marketplace or filter the plugin list by it.

One entry behaves differently. The library marketplace shows up in the list only after something has first been created in it, either in claude.ai or through the Plugins API. If the pipeline looks for the library marketplace and finds nothing, nothing has been created there yet.